# Unit tests that pin down server tool fees (Python)

A billing helper for the Claude API is easy to break during a refactor, and a few tests keep its rules fixed. The helper below reads `usage.server_tool_use`, the object in a response that counts server tool calls, and returns only the per-use fee for web tools in USD. Token costs are computed elsewhere.

```python
SEARCH_FEE_USD = 10 / 1000

def web_tool_fee(usage):
    counts = usage.get("server_tool_use", {})
    return counts.get("web_search_requests", 0) * SEARCH_FEE_USD

def test_one_search():
    usage = {"server_tool_use": {"web_search_requests": 1}}
    assert web_tool_fee(usage) == 0.01

def test_one_fetch():
    usage = {"input_tokens": 25039, "output_tokens": 931,
             "server_tool_use": {"web_fetch_requests": 1}}
    assert web_tool_fee(usage) == 0
```

`test_one_search` encodes the web search rate of $10 USD per 1,000 searches. The function takes no argument for the number of results, and that is deliberate: each search counts as one use whether it returns a short list or a long one.

`test_one_fetch` records the asymmetry between the two counters. A fetch shows up as `"web_fetch_requests": 1`, yet it carries no added charge. The 25,039 input tokens and 931 output tokens in that fixture are still billed at standard rates.

Two rules fall outside these tests and deserve comments next to the code. First, a web search that fails with an error is not billed, so any tally that your application keeps of attempted searches can overstate the fee. Second, the fee is only part of what a search costs. Search-generated content is charged at standard token prices, and results are counted as input tokens both during further searching in the same turn and in the conversation turns that follow.